A developer on a podcast transcript tool signed in through her browser this morning and picked her new team's workspace. Her script, which calls the Claude API, doesn't seem to be using that login. Months ago she had added a key from an older project to her shell setup and forgotten about it.

The behavior follows from how credentials are picked up. After `ant auth login`, the sign-in command of Anthropic's `ant` CLI, both the Anthropic SDK and the CLI use the signed-in credentials automatically. The exception is when the `ANTHROPIC_API_KEY` environment variable is set, and her forgotten line sets it.

To have the sign-in used, she removes that line and runs her script in a shell where `ANTHROPIC_API_KEY` is not set. Her code needs no step to pass the signed-in credentials along.